No password belongs in the string that you pass to `pg_restore` when loading a self-hosted Claude Managed Agents backup on Kubernetes, as you'll be prompted for it. The database name becomes `<database>_restored`, the second database that receives the backup. A certificate path, if present, must lead to a local copy on the machine doing the load. The original string is in the server values file under `migrate.database.url`, with `database.url` as the fallback when the first is unset.